**Q: Which values can `role` come back as on Anthropic's Terraform user data source?**

On the `anthropic_organization_user` data source in the Anthropic Terraform provider, the read-only `role` attribute is a String giving the User's organization role. Nine values are available: "admin", "billing", "claude_code_user", "developer", "managed", "membership_admin", "owner", "primary_owner" and "user". That list is separate from what the `find_one_by.roles` filter accepts, which is narrower and depends on the organization type. For example, Console and API organizations accept `developer` in that filter, while Claude Enterprise organizations accept `membership_admin`. The provider, whose source address is `anthropics/anthropic`, is beta pre-release software.